**I assumed the point of teaching AI skills was getting students to automate their work. Does Claude Academy's Teaching AI Fluency course see it that way?**

It sets the goal further out. For the Description-Discernment loop, which is the craft of building shared context with AI through ongoing conversation, Teaching AI Fluency says that the instructor's job is to help students move beyond automation to genuine augmentation. Automation is the stage to get past. The same lesson describes AI interaction changing from commands into conversations, and it asks students to build real collaborative relationships with AI. When you plan a class on this loop, aim for students who work together with the AI over many exchanges.